An office manager at a plumbing firm has two spreadsheet exports, one from QuickBooks and one from Wave. She wonders whether a cash forecast can read both in the same way.

The `gotchas.md` file of the cash-flow-snapshot skill, in Anthropic's Small Business plugin, warns that CSV column names are inconsistent across accounting exports. According to the file, QuickBooks CSV exports use "Transaction Date", "Amount" and "Transaction Type", while Wave uses "Date", "Amount" and "Account Type". Only "Amount" is named the same in both.

Parsing that requires exact names like "Date", "Amount", "Type" therefore matches neither export in full, and the file says such rigid parsing fails silently. The skill tells Claude to fuzzy-match the headers and to confirm the mapping with the user before computing.